**Q: Our monitoring on the Claude Enterprise MCP tunnel watches the server certificate, and it's been green forever. Surely the renewal job would complain if the CA were about to lapse?**

It wouldn't. The daily renewal signs new server certificates with the install's certificate authority (CA), but it never looks at the CA's expiry date. A server certificate that keeps refreshing on schedule therefore tells you nothing about how long the CA has left, and an expired CA makes requests through the tunnel fail.

Treat the CA as a separate check. With the setup token or "Your own CA" option, an Owner or Primary Owner can read its date on the tunnel's page, reached from **Organization settings > Tunnels** in claude.ai. If you use "Your own CA", replace the CA more than 90 days before that date.